**Is `.analytics` only for Claude Enterprise?**

*We're a regular Console organization. I saw `client.beta.organization.analytics` and skipped it, figuring it was Enterprise-only. Finance now wants token usage and cost numbers. Options?*

Part of that accessor applies to you. The Usage and Cost Analytics API (beta) serves Console and Claude Enterprise organizations alike, and it is separate from the Claude Enterprise Analytics API even though both share `.analytics`.

Its paths are `/v1/organizations/analytics/usage` and `/v1/organizations/analytics/cost`. In the Python SDK, call `client.beta.organization.analytics.usage.list` and `client.beta.organization.analytics.cost.list`. The `ant` CLI commands are `ant beta:organization:analytics:usage list` and `ant beta:organization:analytics:cost list`.

The Admin API's older reports, `GET /v1/organizations/usage_report/messages` and `GET /v1/organizations/cost_report`, are legacy but still supported. They are not in the SDKs and need raw HTTP.